**Q: What does the Anthropic Terraform provider give me under the Grid channel level when I inspect where a Claude Tag setting comes from?**

The level is called `slack_grid_channel`, and in the `anthropic_beta_claude_tag_slack_workspaces` data source it contains one read-only nested attribute, `slack`. That attribute holds Slack's own identifiers for the channel under another workspace. You will find this structure under `items.sources.environment_id`, `items.sources.guest_policy` and `items.sources.instructions`, each of which reports where a workspace's setting comes from. Unlike `slack_channel` and `slack_parent_channel`, which carry a `slack_channel_id` string starting with `slch_`, the Grid channel level puts its identifiers one layer deeper, at a path such as `items.sources.guest_policy.slack_grid_channel.slack`.